A user who wants brand guidelines but names no sources still gives Claude places to look under Tribe AI's Brand Voice plugin for Claude Cowork. A discovery report generated earlier in the same session comes first. Next is the file `.claude/brand-voice.local.md`, consulted for known locations of brand materials. After that come existing materials on connected platforms: Notion, Confluence, Google Drive, Box, SharePoint and Gong. When all of them turn up nothing, the instruction is to suggest `/brand-voice:discover-brand` as the command to run first. This search order belongs to `/brand-voice:generate-guidelines`.